**The `←` key and agent view (Claude Code v2.1.337)**

In Claude Code, `←` can take you from a conversation to agent view, the research-preview screen that shows all your background sessions. Version v2.1.337 changed how many presses that takes in two situations: right after you empty the prompt, and right after you move through prompt history. From that release, one press of `←` opened agent view in both cases. Earlier versions required you to press the key a second time to confirm.